**Q: I elevated to my admin role through PIM as usual, and the Claude for Word deployment still fails in Integrated apps. What am I misconfiguring?**

The elevation method is the cause. The Integrated apps page in the Microsoft 365 Admin Center does not recognize admin roles activated through Microsoft Entra Privileged Identity Management (PIM), so deploying the Claude for Word add-in from such a role fails. Microsoft lists this as a known issue under tracking ID 11126536.

The workaround is to deploy from an admin account where the required role is assigned as permanently active, not PIM-eligible. Individual users are not blocked by this problem. They can still install the add-in themselves from the "Claude for Microsoft 365" listing on Microsoft AppSource.